**I already have a CREATIVE SURVEY account, so I can just add the Ninout connector to Claude and start building forms, right?**

Not quite, because the account covers only one of two requirements. The Ninout connector for Claude needs an account for one of three services on the Ninout platform, namely Ask One, CREATIVE SURVEY, or Fan Fan Fan, and your CREATIVE SURVEY login satisfies that part. It also needs a contract for the Ninout MCP option. Someone with an Ask One or Fan Fan Fan account faces the same second condition. Check whether you hold a contract for the Ninout MCP option, since both the account and that contract are required to use the connector.